**Worked example: a new hire and a departure in a Claude Enterprise organization**

Consider an IT team whose company has a Claude Enterprise organization. The team wants to handle arrivals and departures from its own systems, which is the use Anthropic describes for the Admin API's user management features for IT and admins. These features are in beta, and any Claude Enterprise organization can use them, according to Anthropic's changelog entry of July 14, 2026.

*Arrival.* The team's system first sends the new hire an invite through the Admin API. Invite requests need no beta header. Suppose the invite went to a mistyped address: the system withdraws it and sends another, again with no beta header.

*Group placement.* Next, the team wants the new hire in a group. The Admin API can manage groups and who belongs to them, and these requests are different from invite requests, because each must carry this header:

```
anthropic-beta: ce-user-management-2026-07-13
```

If the team also wants to see the organization's custom roles, the API can read them. Reading is the only operation listed for custom roles, and it needs the same header.

*Departure.* When an employee leaves, the system removes that person from the organization. Removal is a member request, so the beta header is not needed.

Across the sequence, only the group and custom role requests needed `ce-user-management-2026-07-13`. The invite, the withdrawal and the removal did not.